**`CLAUDE_CODE_LOOP_KEEPALIVE`**

`CLAUDE_CODE_LOOP_KEEPALIVE` is Claude Code's way to get one extra iteration of a self-paced `/loop`, about 20 minutes later. It matters because a self-paced loop, one where Claude chooses the delay between iterations, can stop when an iteration ends without Claude scheduling the next one. What it provides in that case is a single additional iteration.